**A subagent that inherits the conversation in Claude Code**

A task handed to a subagent in Claude Code may depend on everything discussed up to that point. One type of subagent begins with exactly that: the parent's conversation so far, along with the parent's system prompt and tools, loaded in place of the fresh context that a subagent otherwise receives. That type is called a fork.